Weeks to months is how long it takes to qualify an alternate supplier before it can ship. Sample parts and first article inspection are needed, a full production-part approval package (PPAP) often is, and a site audit sometimes is. Because that clock is long and has only just started, a quality finding is the moment to begin a sourcing action. To stop readers assuming an alternate will be ready next month, the expected requalification path should accompany the candidate list, as the supplier-quote-request skill in Claude for Manufacturing instructs Claude.